Rebase churn, in the On-Call Kit's fictional example merge-queue reference (Anthropic's anthropics/oncall-kit), is the usual explanation when one pull request is evicted repeatedly and its base is racing a high-merge-rate window. The PR keeps going stale mid-flight. The correlation table says this is not an infrastructure incident and suggests that the author merge during a quieter window. The row rests on weak support and is labeled accordingly: "seen 1×, unverified: INC-119".